After refining a metrics analysis with Claude Cowork, a user may want the same standards applied on later runs. Two routes lead there. One is to ask Claude to turn "what we've done in this task so far into a skill," which creates a skill of the user's own. The other is to ask it to "edit the /metrics-review skill with my feedback," which adapts the Product Management plugin's skill, since `/metrics-review` is meant to be customized.